Ten tools give Claude access to one marketplace plugin's AI marketing data, and their names fall into recognizable groups. Two begin with `ai_`: `ai_citations` and `ai_sources`. Two begin with `brand_`: `brand_positioning_scores` and `brand_safety_scores`. A pair of `list_` tools, `list_accounts` and `list_job_dates`, sits alongside a pair of `search_` tools, `search_concepts` and `search_responses`. The remaining two are `explain_concepts` and `get_brand_account_config`. Together they make up the toolset of the Bluefish plugin for Claude.